Fyxer is a plugin listed in the Claude marketplace. It does two main jobs with a user's email: it searches the inbox, and it drafts replies written in the user's own voice. The listing's tagline for Fyxer reads "Search your inbox, and draft replies in your voice", and the page offers an "Add to Claude" link.